The files in a craft brewery's batch-log plugin are fine, but the automatic check on the newest build never finished. The developer wants the same files checked a second time and is hunting for a "run again" request.

The Plugins API on Claude Platform has no request for a new content scan, and reading a version through it never starts one. Two routes give a new scan of the same files:

- **Upload them again.** For an organization-owned plugin in a `manual` marketplace, upload the files as a new version, which gets its own scan.
- **Retry in claude.ai**, if it offers a retry. That scans the waiting version or, when there is none, the served version. It cannot scan any other version, such as a release pipeline's new build.

When neither route is open, contact support.